**Q: Which usage tier do we need for fast mode on Claude Fable 5.2? Is there a form to fill in?**

There is no request step. Any organization in the Start, Build or Scale usage tier receives a default fast mode rate limit for Claude Fable 5.2, and the same is true for Claude Mythos 5.2 and Claude Opus 5.5. You can set `speed: "fast"` on a Messages API request to those models and get up to 2.5x higher output tokens per second at premium pricing.

The Evaluation tier is the exception. An organization there has to move up to Start, Build or Scale before it can use fast mode with these three models. The default limit is stated for those models specifically, so don't extend it to Claude Opus 5 or Claude Opus 5.6.